**Questions and Answers: Creating and Deleting with the Kit MCP**

*What is the Kit MCP?*

It is the Claude marketplace listing for Kit, which is described there as "Email marketing for creators." The listing says that users can analyze newsletter performance, draft and schedule emails, manage subscribers and tags, and build sequences from Claude. Its capabilities are listed as tools, meaning named operations on a Kit account.

*Which tools create something new?*

The creation tools include `create_broadcast`, `create_custom_field`, `create_landing_page`, `create_product`, `create_sequence`, `create_sequence_email`, `create_snippet`, `create_subscriber`, `create_tag` and `create_webhook`.

*Which tools delete something?*

The deletion tools include `delete_broadcast`, `delete_custom_field`, `delete_sequence` and `delete_sequence_email`. For removing tags in bulk there is `bulk_delete_tags`.

*Do creation and deletion tools come in pairs?*

Four objects have matching names on both sides. Broadcasts have `create_broadcast` and `delete_broadcast`. Custom fields have `create_custom_field` and `delete_custom_field`. Sequences have `create_sequence` and `delete_sequence`, and sequence emails have `create_sequence_email` and `delete_sequence_email`. Tags follow a slightly different pattern, since `create_tag` is named for one tag while `bulk_delete_tags` is a bulk tool.

*Which tools relate to building sequences?*

Building sequences is one of the four activities in Kit's marketplace description, and the tool names treat a sequence and a sequence email as separate objects. A creator working on a sequence in Claude has `create_sequence` and `create_sequence_email` for making them, and `delete_sequence` and `delete_sequence_email` for removing them.